**Q: I figured 70% would be enough to pass the last quiz in AI Fluency for Builders, since that's the cutoff on most online courses I've taken. Am I right?**

No, the bar is higher than that. On Claude Academy, the final quiz of the AI Fluency for Builders course is passed with a score of 80% or higher, so a 70% result falls short. Exactly 80% counts as a pass, as does anything above it. The quiz has 8 questions, which leaves little room for wrong answers. Reaching the passing score is what gets the course's completion badge added to your account.